An office manager is asked to sort out a colleague's trip: a plane ticket, a rental car, two nights downtown in a European capital and payment for all of it. He has noticed a travel plugin in the Claude marketplace and hopes it will handle the lot. The Novasol plugin will not, and its listing is explicit on the point. It covers self-catering holiday rental search only. It does not cover hotels, flights, car hire, package holidays, city apartments for short-term urban stays, aggregate price statistics, or any booking or payment action. Every item on the manager's list falls among those exclusions. The plugin would fit a different request, such as finding a self-catering holiday home for given dates, guests and budget.